Samir coordinates volunteers for a food bank. He has gathered templates and scheduling notes for Claude to use, and he can't tell whether his main instruction file is finished.

That file is SKILL.md, the required file in a skill, which is a package of instructions and resources for Claude. The skill-creator guide in the plugin-dev plugin (anthropics/claude-plugins-official) says to complete it by answering three questions:

1. What is the purpose of the skill, in a few sentences?
2. When should the skill be used?
3. In practice, how should Claude use the skill?

The third answer carries a requirement: all reusable skill contents should be referenced so that Claude knows how to use them. Samir checks his draft against the list, sees that one template in `assets/` is never mentioned, and adds a line explaining how to use it.